Lucía is writing a dashboard that logs traffic between a support bot and its tool servers. She wants to label each reply as finished or waiting on someone, and has been guessing from which fields are present.

The Model Context Protocol (MCP) proposal SEP-2322, "Multi Round-Trip Requests" (created 2026-02-03, Final), puts that label in each result's `resultType` field:

```typescript
export type ResultType =
 | "complete"
 | "input_required"
 | string;
```

A value of `"complete"` means the request succeeded and the result holds the final content. A value of `"input_required"` means the request is incomplete and the result holds an `InputRequiredResult`, the object through which a server asks the client for more input. The open `string` leaves room for extensions. A result with no `resultType` should be read as `"complete"`. The SEP preserves the accepted design, while the current MCP specification is the authority.